# Three progressive disclosure patterns compared

The skill-creator skill, part of the financial-analysis plugin in Anthropic's financial-services GitHub repository, offers three patterns for dividing a skill's content between SKILL.md, its main instruction file, and separate files that Claude reads only on demand. Its key principle is that a skill supporting multiple variations, frameworks or options keeps only the core workflow and selection guidance in SKILL.md. Variant-specific details, such as patterns, examples and configuration, move into separate reference files.

| Pattern | What SKILL.md holds | Example skill | What is read later |
|---|---|---|---|
| 1. High-level guide with references | A quick start plus links to advanced features | PDF processing | FORMS.md, REFERENCE.md or EXAMPLES.md, only when needed |
| 2. Domain-specific organization | Overview and navigation, or workflow and provider selection | BigQuery; cloud-deploy | Only the file for the relevant domain or variant |
| 3. Conditional details | Basic content with links to advanced content | DOCX processing | REDLINING.md or OOXML.md, only when the user needs those features |

Pattern 1 gives each advanced feature its own file. The PDF example opens with text extraction using pdfplumber, then sends form filling to FORMS.md, the API reference to REFERENCE.md and common patterns to EXAMPLES.md.

Pattern 2 divides by subject so that irrelevant context is never loaded. The BigQuery example has finance.md, sales.md, product.md and marketing.md, and a question about sales metrics leads Claude to read sales.md alone. The same idea applies to frameworks and variants: the cloud-deploy example has aws.md, gcp.md and azure.md, and only aws.md is read when the user chooses AWS.

Pattern 3 ties each link to a particular need. In the DOCX example, simple edits are covered in SKILL.md itself, tracked changes point to REDLINING.md, and OOXML details point to OOXML.md.